Two Go import paths end in `aws`: `github.com/aws/aws-sdk-go-v2/aws` and the Anthropic Go SDK's `github.com/anthropics/anthropic-sdk-go/v2/aws`, which provides beta support for Claude Platform on AWS. Importing them together produces a name collision unless one is renamed. The Anthropic package is therefore brought in under the alias `anthropicaws`, which is why its constructor is written `anthropicaws.NewClient(ctx, cfg)`.

```go
import anthropicaws "github.com/anthropics/anthropic-sdk-go/v2/aws"
```